Clearing old tool results or thinking blocks with context editing, a beta feature of the Claude Messages API, changes the conversation history sent to the model. It also interacts with another Claude Platform mechanism, one whose purpose is to cut both spending and response latency by caching the prefix of a prompt. That mechanism is prompt caching, and a developer adding context editing to an application that already uses it should account for the interaction.